Aisha, a network engineer at a shipping firm, suspects that the company's LLM gateway hands out an incomplete set of certificates, since Claude Desktop on third-party (3P) users see `SSL certificate verification failed (UNABLE_TO_VERIFY_LEAF_SIGNATURE)` in the Claude tab. She wants evidence before touching the configuration.

One terminal command shows which certificates the gateway sends. She runs it on a machine that connects to the gateway directly, using her gateway's host name in place of `llm-gateway.example.corp`:

```bash
openssl s_client -connect llm-gateway.example.corp:443 -servername llm-gateway.example.corp -showcerts </dev/null
```

In the output she looks for the intermediate certificate that issued the gateway's certificate. If it isn't there, she configures the gateway, or the load balancer in front of it, to send its full certificate chain. A private certificate authority that the device doesn't trust can produce the same error, so that remains the other cause to check.